`Get*` and `List*` expose several configuration records on Claude Platform on AWS while withholding the secret part of each. With these IAM wildcards a principal sees every vault but no credential secrets, and every webhook but no signing secrets. It sees registered encryption key ARNs and metadata without key material, and the organization's telemetry destinations without their header values. `AnthropicReadOnlyAccess`, `AnthropicInferenceAccess` and `AnthropicLimitedAccess` all include the wildcards.